Onboarding for a chain of dance studios has stalled in a class-description writer. The studio manager approved paying for Claude usage, the server's token request timed out, and a second attempt came back with `invalid_grant`. The developer wonders whether a third attempt might work.

This is the code exchange of Linked billing (Claude Platform OAuth, beta), in which the back end sends an authorization code to `auth.claude.com` to create a connection between the customer's Claude organization and a user profile. After a timeout followed by `invalid_grant`, the developer checks whether the customer is linked. The Claude Console lists linked customers on the OAuth app's **Overview** tab under **Linked customers**.

If the studio chain isn't linked, the back end starts again from the pushed authorization request, and the manager approves once more. A linked customer is a different case, where recovery depends on the scopes requested.